# Worked example: getting Claude Code onto the Amazon Bedrock Mantle endpoint

Priya wants Claude Code to use Mantle, the Amazon Bedrock endpoint selected by the `CLAUDE_CODE_USE_MANTLE` environment variable. She meets three problems in sequence.

**First problem: the label is missing.** She sets the variable in one terminal, starts `claude` in another, and runs `/status`. The output should read `Amazon Bedrock (Mantle)`, but it doesn't. A missing label means the Claude Code process never received the variable. Priya could export it in the shell from which she launches `claude`. She takes the other supported route and adds it to the `env` block of her Claude Code settings file. On her next run, `/status` displays `Amazon Bedrock (Mantle)`.

**Second problem: a `403` that names a permission.** Her first prompt fails with a `403`. The thing to check in any Mantle `403` is whether the message mentions an IAM action, which is an AWS permission. This one mentions an action starting with `bedrock-mantle:`, so her IAM identity needs that action. Once it is granted, the error goes away.

**Third problem: a `403` that names nothing.** She requests a different model and receives another `403`, this time with no IAM action in the message. Her credentials are valid, since they worked moments earlier. That combination means her AWS account has not been granted access to this particular model. Priya contacts her AWS account team and asks them for access.